# Troubleshooting: Claude on iOS Won't Complete an App Action

Several actions that seem to fail in the Claude iOS app are known limits of its integration with iOS apps. Match the symptom below.

**Claude won't create or rename a list in Reminders.**
Claude works on items within existing lists and cannot create or edit the lists themselves. Make the list in the Reminders app first. With Reminders access granted, Claude can then create reminders, add items ("Add milk and eggs to my grocery list"), set due dates, priorities and notes, and manage recurring reminders.

**Claude can't change a calendar event.**
The ability to edit an event depends on your ownership of that event, so check who owns it. Given calendar access, Claude can still find free slots, schedule meetings and create new events, including repeating ones like "Add a weekly team standup every Monday at 9 AM."

**"Near me" requests don't use your location.**
Check your plan first: Team and Enterprise members can't access the location tool at this time. On other plans, Claude requests location access when it isn't already granted. Permissions can be managed in your device settings under Settings > Claude.

**Claude can't find a person in your address book.**
This is expected, because Claude has no direct access to your contacts.

**Health questions don't draw on Apple Health.**
Health features are in beta, restricted to Pro, Max and Ultra plans, and limited to users in the US.

**Claude won't log a weight or a workout.**
Its access to Apple Health is read-only. Claude can analyze the data but cannot write or modify entries.